Claude Haiku and Claude Sonnet traffic got the same rate limits as Claude Opus, tier for tier, when Anthropic raised Claude API limits on June 26, 2026. Organizations did not need to act. No one's limits went down, and most organizations landed in a higher tier, which they could check in the Claude Console at platform.claude.com/settings/limits. The consolidated tiers were named Start, Build and Scale.